Kofi keeps a hand-typed list of the tools his chatbot may offer to Claude, copied from the program that actually provides them. He would prefer that his application simply ask the provider what it has. The Model Context Protocol (MCP) defines a message pair for this. The MCP client, the component in Kofi's server that talks to the provider, sends a ListToolsRequest to the MCP server, the program that provides the tools. The message amounts to the question "what tools do you provide?" The MCP server replies with a ListToolsResult, which contains the list of available tools. Kofi's application does not build these messages itself. It asks the MCP client for the available tools, the client performs the exchange, and the application can then send that list to Claude along with the user's query.